**Prompts that a mod's approval can't remove**

Starting with Claude Code v2.1.292, some prompts appear even when an installed mod has approved the call in its `tool.check` handler. These are the prompts for tools that need a person to respond. Claude Code calls them tools that require user interaction, and examples include `AskUserQuestion` and any MCP tool marked `requiresUserInteraction`.